A remote Claude/Cowork connector is not yet part of the PDF Tools package, according to the plugin's Claude marketplace listing. Anyone checking where it runs should look to local setups instead. The listing names Claude Desktop as a target, along with other local MCP hosts, meaning the local applications that receive the content PDF Tools returns from a document.